To find the address at which a Claude Code session receives messages from your other local sessions, or to learn why it has no such address, run `/status` in that session. If cross-session messaging is present, the output includes either the session's inbox address or the word `unavailable` followed by the reason Claude Code failed to set up an inbox. Both appear in the row labeled `Peer address`.